Priya maintains a prompt that turns product details into store listings. Every time she edits the wording, she tries it on the same two products she typed by hand months ago, and she suspects those two hide plenty of failures.

The Claude Cookbook has a notebook for this, titled "Generate synthetic test data for your prompt template" and published August 16, 2024. It shows how to use Claude and the Claude API to generate synthetic test cases, meaning made-up but realistic values for the placeholders in a prompt template. Those cases serve to evaluate the template and to improve it.

The notebook is written in Python with the `anthropic` package and sets its model to `claude-sonnet-5-5`. Priya gives it her listing template, and the notebook's functions find the placeholders and ask the model to write values for them.